A developer behind a gym membership app packaged her team's reporting know-how for Claude and dropped the database schema into the same folder as the instructions. In testing, Claude follows the instructions but never opens the schema file.

The thing to check is whether the instructions point to it. In Agent Skills on Claude Platform, a Skill is a directory whose main instructions live in `SKILL.md`, and Claude accesses the other bundled files only when they are referenced. Once the Skill triggers, Claude reads `SKILL.md` with bash. If those instructions refer to another file, such as a database schema or a guide like `FORMS.md`, Claude reads it with additional bash commands.

She adds a reference to the schema file in `SKILL.md` and says when it applies. A link takes this form:

```markdown
For advanced form filling, see [FORMS.md](FORMS.md).
```